**Found `2023-01-01` in the config of a Claude client that nobody has touched in ages. How far behind are we?**

Two versions. `2023-01-01` was the initial release of the Claude API. It was followed by `2023-06-01` and then by `2026-10-21`, which is the newest. These dates are the values that a client sends in the `anthropic-version` request header.

Anthropic recommends using the latest API version whenever possible, so `2026-10-21` is the one to aim for. The guide titled "Migrating to API version 2026-10-21" shows how to upgrade. One exception applies if the client goes through Amazon Bedrock: `2026-10-21` is available there for Claude 4.7 and later models, and earlier Claude models on Bedrock keep the API version they use today.